**Asking a server what Claude will discover**

Dele maintains internal utilities for a logistics team and has a small tool server for Claude running on his laptop. He wants to see exactly which tools Claude will find when it connects, without rereading his own code and guessing.

His program is an MCP server, which gives Claude tools it can call. It is written in JavaScript with the MCP TypeScript SDK and listens over Streamable HTTP at `http://localhost:3000/mcp`. When Claude connects, it sends a `tools/list` request to learn what tools exist. Dele can send the same request by hand from a second terminal while the server runs in the first:

```bash
curl -sS -X POST http://localhost:3000/mcp \
  -H 'Content-Type: application/json' \
  -H 'Accept: application/json, text/event-stream' \
  -d '{"jsonrpc":"2.0","id":2,"method":"tools/list","params":{}}'
```

The `Accept` header is required. Without it, the server answers `406 Not Acceptable`.